**Two sample runs of the Tres Finance Commit skill, compared**

A Commit in Tres Finance collects on-chain data for onboarded wallets. The tres-data-collection-commit skill, part of the TRES Finance plugin in the anthropics/claude-plugins-community repository, illustrates its use with two scripted dialogues between a user and Claude.

| | First-time onboarding | Quick balance refresh |
|---|---|---|
| Opening request | "I just uploaded my wallets. Collect the data." | "Can you just pull balances for my Ethereum treasury wallets?" |
| Mode chosen | Full data (transactions and balances) | Balances only |
| Wallets | All wallets in the org | Treasury Hot and Treasury Cold |
| Wallet lookup shown | None | `internalAccount` query resolving the two names |
| Summary lists | Org, mode, all wallets | Mode, plus each wallet's address and chain |
| Call | `triggerCommit(balancesOnly: false)` | `triggerCommit(balancesOnly: true, internalAccountIds: [...])` |

The calls differ in two ways. The onboarding run sets `balancesOnly` to `false` and sends no wallet IDs, since every wallet is included. The refresh sets it to `true` and passes the IDs of the two resolved wallets.

Both dialogues put the mode question to the user. In the refresh, the phrase "just pull balances" already implies the answer, so the script has Claude mark balances only as the fitting option while still offering both choices.

Neither run waits for the data to arrive. The onboarding dialogue ends by suggesting balance validation once collection finishes, and the skill stops there. Exiting straight after the trigger is a deliberate choice in version 1 of the skill, on the grounds that full-data commits can run for a long time and synchronous polling inside a chat is painful for the longest ones.